Not knowing a labor rate, burden rate, margin or downtime cost does not stall a plant's setup. The missing rate gets a clearly marked placeholder and a stated assumption, and the gaps list shows it by name with no value attached. Later a user can say "update our labour rate" and supply the real figure, which is then confirmed and removed from the list. The `onboarding` skill of the Claude for Manufacturing plugin works this way because it accepts "I'd have to ask" as a full reply.